Risk analysis and opportunity mapping is the phase of AI-assisted COBOL modernization that follows the mapping of the codebase, in Anthropic's description. AI assesses which components are safe to move and which need careful handling. Modules with high coupling can be riskier to modernize, while isolated components surface as candidates for early, independent modernization. Duplicated logic points to refactoring opportunities. Areas with accumulated technical debt get documented before they turn into surprises during the migration.